**Side-by-side comparison: starting and reading a tool runner on a Haiku, Fable or Mythos model**

Opus and Sonnet are not the only choices for the beta tool runner, the SDK helper that executes tools on Claude's behalf. It also supports `claude-haiku-5-5` and `claude-haiku-4-5-20251001`; `claude-fable-5`, `claude-fable-5-1` and `claude-fable-5-2`; and `claude-mythos-preview`, `claude-mythos-5`, `claude-mythos-5-1` and `claude-mythos-5-2`. The chosen ID goes in the `model` argument.

In the snippets, `client` is an Anthropic client. `calculate_sum` is a Python function defined with `@beta_tool`, and `calculateSumTool` is its TypeScript counterpart built with an SDK tool helper.

Python:

```python
runner = client.beta.messages.tool_runner(
    model="claude-haiku-5-5",
    max_tokens=1024,
    tools=[calculate_sum],
    messages=[{"role": "user", "content": "Add 48 and 9."}],
)
for message in runner:
    print(message)
```

TypeScript:

```typescript
const finalMessage = await client.beta.messages.toolRunner({
  model: "claude-fable-5-2",
  max_tokens: 1024,
  tools: [calculateSumTool],
  messages: [{ role: "user", content: "Add 48 and 9." }]
});

for (const block of finalMessage.content) {
  if (block.type === "text") {
    console.log(block.text);
  }
}
```

**What matches.** Both entry points sit in the `beta.messages` namespace. Both calls supply the same four values, `model`, `max_tokens`, `tools` and `messages`, and both place helper-defined tools directly in `tools`.

**What differs.** Python names the method `tool_runner` and uses keyword arguments, while TypeScript names it `toolRunner` and uses one object. The Python snippet loops over the runner and prints each message. The TypeScript snippet awaits the call to obtain the final message, then walks its `content` and logs the `text` of those blocks whose `type` is `"text"`.